**Connecting Claude Code to a deployment endpoint**

Giving Claude Code access to a deployment service over HTTP means telling it the transport, the address, the authorization header, and how long to wait. Using a distinct bearer token variable for each environment means a job holding one token cannot authenticate to the others. All of this goes in an entry under `mcpServers` in the project's `.mcp.json`, as in this production server:

```json
"deploy-prod": {
  "type": "http",
  "url": "https://deploy.example.com/mcp/prod",
  "headers": { "Authorization": "Bearer ${DEPLOY_PROD_TOKEN}" },
  "timeout": 600000
}
```